When a CLAUDE.md or AGENTS.md file has grown bloated, the Claude marketplace lists a plugin meant to audit it and produce a lean rewrite. Variants of those two agent-instruction files are covered as well. If no such file exists yet, the same plugin can write one from scratch, and it does so by what its listing calls the 200-line "recipe book" principle. The plugin's name is MSApps Agents MD Optimizer.